**Q: My draft PR has had a red check all morning and PR Steward hasn't touched it. Is something broken?**

Probably not, because PR Steward skips drafts. It also skips pull requests from forks and pull requests opened by someone without write access to the GitHub repository. In a repository set to **On**, marking your draft as ready for review starts it. If your team wants help earlier, an Owner or Claude Ship admin can change the repository's setting so that PR Steward includes drafts. The same people can change the setting in the other direction, so that PR Steward normally starts only when someone asks it to. PR Steward is in public beta on Claude Team and Enterprise plans.